Logging when a screen share starts and stops takes two status checks in the Zoom Windows Meeting SDK example from the Zoom plugin in anthropics/knowledge-work-plugins. The start is recognised by `Sharing_Self_Send_Begin` and the stop by `Sharing_Self_Send_End`:

```cpp
if (status == Sharing_Self_Send_Begin) {
    std::cout << "[SHARE] User " << userId << " started sharing" << std::endl;
} else if (status == Sharing_Self_Send_End) {
    std::cout << "[SHARE] User " << userId << " stopped sharing" << std::endl;
}
```

Both checks sit inside an override of `onSharingStatus(SharingStatus status, unsigned int userId)`. The plugin's guide puts that override in a class derived from `IMeetingShareCtrlEvent` and names the class `ShareEventListener`.